# Handover memo: the async loop you are inheriting

You are taking over our Python test agent, which follows Anthropic's tutorial for async tools. It calls the Claude Messages API directly with `claude-opus-5-6`, because the SDK's tool runner doesn't support async tools.

**Writing to the history.** Use `add_response` for Claude's responses and `add_results` for tool results. The pair implements the async tools rules for sending a late result, which is the final result of a call that first reported it was running.

**Routing.** Calls are dispatched by `match call.name`:

| Name | Immediate reply |
| --- | --- |
| `run_tests` | The tests start, and the result has `"status": "running"` |
| `list_packages` | A final result, even during a test run |
| `wait` | Deferred until the other calls are handled |
| Anything else | `Unknown tool: <name>` with `"status": "failed"` |

**Sequence.** Keep this order for a response that contains tool calls. The loop works out how long it may hold `wait` calls, collects late results through `take_finished(limit)`, answers the other calls, and answers the `wait` calls after all new work has started. Storage comes last:

```python
add_response(response.content)
add_results([*first_results, *late_results])
```

Moving `add_response` earlier is unsafe, since an error during a hold would leave a stored call without a result.

**Normal endings.** `run_loop` returns when Claude finishes its turn with nothing running, and also when Claude finishes its turn and 30 minutes pass without a running call completing. The third ending is this check, which keeps a response such as a `max_tokens` stop out of `messages`:

```python
if response.stop_reason not in ("tool_use", "end_turn"):
    print(f"Claude stopped early: {response.stop_reason}")
    return
```